The list of testers has vanished from your Linked billing app in the Claude Console, their connections still stand, and linking now reads **Any Claude user**. In the Claude Platform OAuth beta, those are the signs that Anthropic approved the submission, ending the **In review** period that starts when you submit (apps under invoiced billing skip that review). On the OAuth apps page, the now-live app shows the status **Active**.